An issue, in Anthropic's archived riv2025-long-horizon-coding-agent-demo, is a GitHub issue that represents a build request for the autonomous coding agent. It becomes eligible only when an authorized approver adds a 🚀 reaction. Its progress is tracked through four states: open, then the `agent-building` label, then the `agent-complete` label, and finally closed.